Wi-Fi at a campground office comes and goes. The reservation agent's availability check finishes fine, but posting the answer back sometimes fails, and the camper's request goes nowhere.

In Claude Managed Agents, an unanswered call keeps waiting, so replies deserve far more retries. For a session created with async tools (`async_tools={"type": "enabled"}`, which lets the agent continue while calls run), route every `user.tool_confirmation` and `user.custom_tool_result` through a single Python helper built on `client.with_options(max_retries=100)`:

```python
def send(reply) -> None:
    client.with_options(max_retries=100).beta.sessions.events.send(session.id, events=[reply])

send({"type": "user.tool_confirmation", "tool_use_id": call.id, "result": "allow"})
```

The `user.message` that opens the turn doesn't use the helper. It goes out with a plain call:

```python
message = {"type": "user.message", "content": [{"type": "text", "text": "Find a tent site for Friday."}]}
client.beta.sessions.events.send(session.id, events=[message])
```

Call `send` from background threads so that the event loop keeps reading.